# Reference: why Claude Code artifacts are off, and what `enableArtifact` can change

Artifacts, the live pages that Claude Code publishes to claude.ai, can be off because of the context that a session runs in or because someone disabled them.

## Off by default

| Context | State |
| :- | :- |
| Agent SDK | Off by default |
| GitHub Action | Off by default |
| MCP-server contexts | Off by default |
| `-p` flag, run from your own terminal or scripts | Off by default |
| `CLAUDE_CODE_DISABLE_NONESSENTIAL_TRAFFIC` set | Off by default |

## Turned off deliberately

| How they were turned off | What follows |
| :- | :- |
| In a `--settings` file | No settings file re-enables them |
| With `CLAUDE_CODE_DISABLE_ARTIFACT` | No settings file re-enables them |
| By an administrator in managed settings | No settings file re-enables them |
| `"enableArtifact": false` in `.claude/settings.json` or `.claude/settings.local.json` | Off for sessions that load that file |

## How the project files treat the key

In a project's `.claude/settings.json` and `.claude/settings.local.json`, the `enableArtifact` key works in one direction. A value of `false` disables artifacts for the sessions that load the file, while `true` in either file doesn't bring them back. Claude Code v2.1.242 or later is required for the key to be honored in project and local settings.

Consider a developer whose administrator disabled artifacts in managed settings. Adding `"enableArtifact": true` to `.claude/settings.local.json` changes nothing, and the same edit in any other settings file is equally ineffective.